**Version set in two places for a Claude Code plugin: which wins?**

I bumped `version` to 2.0.0 on the plugin's entry in `marketplace.json`, but the plugin's `plugin.json` still says 1.4.0. I figured the marketplace overrides it.

**Answer:** For `version`, it works the other way around. When both the marketplace entry and the plugin's own manifest, `plugin.json`, set `version`, `plugin.json` takes precedence, so 1.4.0 is the value that applies in your case. `claude plugin validate` also warns about this situation. To ship 2.0.0, change the number in `plugin.json`.

The precedence rule differs by field. For `defaultEnabled`, for example, the entry's value takes precedence over the one in `plugin.json`.